Sole responsibility for investment decisions, client communications, supervisory review and recordkeeping stays with the user of Anthropic's advisor plugin, as does compliance with applicable laws, regulations and firm policies. When a user acts on an output, Anthropic does not monitor or supervise that action, nor assess whether it is suitable, legal, appropriate or compliant. This allocation is stated in the disclosure for Claude for Financial Advisors.